After a CLI sign-in, or with Workload Identity Federation in place, a C# program can call Claude without assigning `ApiKey` or `AuthToken`, because the Anthropic C# SDK's client can find a credential from those sources:

```csharp
using Anthropic;

AnthropicClient client = new();
```

Some credential is still required. When the client has none from any source, the Claude API rejects the call with a 401 error.